**Changing an existing memory on Amazon Bedrock**

Modifying a memory that sits in a memory store takes a POST request aimed at that specific memory. The trailing `{memory_id}` segment distinguishes this call from the POST that creates a memory, whose path stops at `memories`.

```
POST /anthropic/v1/memory_stores/{memory_store_id}/memories/{memory_id}
```

Within the Memories (Amazon Bedrock) beta API on the Claude platform docs, this operation goes by the name Update a Memory.